Fatima maintains an older reporting application full of hand-written database queries, and she worries that a crafted input could change what a query does. That attack is called SQL injection, and the Opsera DevSecOps plugin from the Claude plugin marketplace has a command that detects it:

```
/sql-security
```

Besides SQL injection risks, the command detects exposure of PII, or personally identifiable information. The plugin's SQL security tool also finds privilege escalation risks, where someone could gain more access than intended. For the problems it finds, the tool offers AI-powered auto-fix suggestions, so Fatima gets proposed corrections along with the findings. The plugin requires an Opsera account, and a free trial is available.